**`anthropic.BetaToolRunnerParams` in the Claude Go SDK**

`anthropic.BetaToolRunnerParams` is passed, along with a `[]anthropic.BetaTool` slice, to `client.Beta.Messages.NewToolRunner`, which creates the beta tool runner that executes tools and keeps the conversation going. Request settings are nested one level down: its `BetaMessageNewParams` field contains `Model`, `MaxTokens` and `Messages`. User turns come from `anthropic.NewBetaUserMessage` wrapped around `anthropic.NewBetaTextBlock`.

```go
runner := client.Beta.Messages.NewToolRunner(
	[]anthropic.BetaTool{getWeather, calculateSum},
	anthropic.BetaToolRunnerParams{
		BetaMessageNewParams: anthropic.BetaMessageNewParams{
			Model:     anthropic.ModelClaudeOpus5_6,
			MaxTokens: 1024,
			Messages: []anthropic.BetaMessageParam{
				anthropic.NewBetaUserMessage(anthropic.NewBetaTextBlock("What's 15 + 27?")),
			},
		},
	},
)
```